**Q: When my dev page hangs in the live preview of Claude Desktop's Code tab, will the app tell me what's wrong, and can I stop the load?**

Yes to both, as of Claude Desktop v1.18286.0 (2026-07-02), which improved the Code tab's live preview. After that release the preview reported connection and loading status, including two awkward cases: a page that arrived but never finished loading, and a server that overloaded itself with requests. The release also added browser-style Back, Forward, and Reload/Stop controls, and Reload/Stop is the one to use on a hanging page. In addition, it let you close other preview tabs.